**If we try `fastModePerSessionOptIn` in Claude Code for a while and then drop it, will it have wiped everyone's fast mode preference?**

No, nothing gets erased. While `fastModePerSessionOptIn` is `true`, Claude Code stops honoring a saved `fastMode: true` at the start of a session, so each person has to run `/fast` per session. The `fastMode` key itself stays where it was in their user settings file, `~/.claude/settings.json`. Once you turn `fastModePerSessionOptIn` off, the earlier behavior returns: new sessions on a supported model begin with fast mode on for people who had it saved. On Fable 5.2 that still depends on their having turned fast mode on while using Fable 5.2.